Testing with a custom connector, a connector added to Claude by URL, lets a developer check whether embedded sites are available to their own organization. Embedded sites are websites that an MCP App loads in an `<iframe>`, and for custom connectors they are available to a limited set of organizations. The test result covers the developer's organization alone and doesn't reveal what people in other organizations see.